Sam is changing careers and teaching himself law, and he has only two documents to share with the claude-for-legal law-student plugin. He wonders whether setup is pointless with so little.

The setup interview, `/law-student:cold-start-interview`, targets 10 to 20 study materials across outlines, graded work, exam prep materials and class specifics. Two thresholds apply below that range:

- **Fewer than 10 items:** the practice profile, the file that records what the interview learned, gets a LIMITED DATA flag. Skills still work, but outputs are thinner because Claude has less of the student's actual work to pattern-match on.
- **3 or fewer items:** a strong LIMITED DATA caveat applies, and skills will be generic until more is added.

Sam falls under the stronger caveat. After gathering more material he can rerun setup:

```
/law-student:cold-start-interview --redo
```